A backend engineer on a freight-tracking service builds her command-line tools from source with Go. She wants to do the same with the tool for administering her company's Claude Console organization, but after building it her shell can't find the command.

The `ant` CLI, whose latest version is needed to sign in with the `org:admin` scope, supports a source install. This requires Go 1.26.11 or later:

```bash
go install github.com/anthropics/anthropic-cli/v2/cmd/ant@latest
```

`go install` writes the binary to `$(go env GOPATH)/bin`. If that directory is missing from her `PATH`, the shell has no way to locate `ant`. Adding it fixes the lookup:

```bash
export PATH="$PATH:$(go env GOPATH)/bin"
```

The export is needed only when the directory isn't already on `PATH`.